**Q: I assumed the Storage window in Claude Desktop skips anything in a project I'm still using. What does it really remove for chats and tasks?**

It doesn't skip those. In Claude Desktop on third-party (3P), the **Storage** window, where users free up disk space, deletes inactive chats and tasks. That includes runs of scheduled tasks and inactive chats and tasks of a project that is in use. Pinned sessions are excluded. Along with each chat or task go the files, live artifacts, designs, and slide decks that automatic deletion of idle sessions deletes with it.

Other files stay, such as a task's live artifacts, designs, and slide decks, the rest of `~/Claude/`, and files in folders that you connected. You can't undo these deletions.